**Capacity planning: how many schedules, how often, and how punctual**

A team that intends to give many recurring jobs to Claude Managed Agents has three numbers to plan around. The jobs would be scheduled deployments, a beta feature managed through the Deployments API in the Claude API, in which an agent starts sessions autonomously according to a cron schedule.

**Count.** An organization can hold up to 1,000 scheduled deployments. Suppose the plan is one deployment for each of 400 projects, with separate morning, midday, and evening deployments. That comes to 1,200, which is over the limit. Anthropic support is the contact for organizations that need more.

**Frequency.** The `schedule` consists of a cron `expression` and a `timezone`, and its finest granularity is one minute. A job that must fire every 30 seconds cannot be expressed.

**Punctuality.** To spread load, the platform applies jitter to actual execution. The jitter reaches up to 15 percent of the interval between runs, bounded by a 5-second minimum and a 9-minute maximum. Applying the percentage to some common intervals:

- Every minute: up to 9 seconds.
- Every 20 minutes: up to 3 minutes.
- Every hour: up to 9 minutes, which equals the maximum.
- Every day or week: still up to 9 minutes, because the maximum applies.

The times listed in `schedule.upcoming_runs_at` on the deployment object do not include jitter. They show the schedule exactly as configured, so a downstream job that waits on an agent's output should allow for the difference.